The `anyOf` keyword lists alternative schemas for one value in Claude structured outputs, which cover JSON outputs and strict tools. Annotations such as `title` and `description` may appear beside it:

```json
{
  "title": "Order reference",
  "anyOf": [{ "type": "string" }, { "type": "integer" }]
}
```

Keywords such as `type` or `properties` may not: placing them in the same schema object as `anyOf` returns a 400 error. The related keywords `oneOf` and `not` are rejected with a 400 error as well. Some rules differ on Claude 5.5 and earlier models.